Empty text segments in a `Transcript.Response` entry mark where Claude made server tool calls (web search, web fetch, code execution) in a Swift app using the beta Claude for Foundation Models package on the OS 27 betas. To render calls in place, pass each segment to `claudeServerToolActivity(for:)`, which yields a `ClaudeServerToolActivity` or, for other segments, `nil`.

```swift
for case .response(let entry) in session.transcript {
  for segment in entry.segments {
    if let activity = entry.claudeServerToolActivity(for: segment),
       case .webSearch(let search) = activity.content {
      print(search.query)
    }
  }
}
```

The `outcome` may be missing if a client-side tool was called in the same turn and the result landed in a later response; `claudeServerToolActivities` alone matches them up.